Lucía, a designer who codes, has folders with spaces in their names and has been renaming files just to point Claude Code at them. She also types out long paths when passing a file to a custom command or editing her personal configuration.

The @-mention, typing `@` to refer to a file, improved across three Claude Code releases in August 2025. Version 1.0.70 (August 7, 2025) added support for @-mentions in slash command arguments. Version 1.0.83 (August 18, 2025) supported files with spaces in the path, so the renaming can stop. Version 1.0.84 (August 18, 2025) added `~/.claude/*` files to the suggestions, for easier agent, output style and slash command editing.

Lucía can type `@` and pick the file in each of these cases.